**Who decides when a subagent is called?**

The application doesn't. With Claude Managed Agents (beta), the choice to split off a task belongs to the coordinator, the agent that leads a multiagent session. A developer writes no dispatcher, queue or result collector, and the client's view stays at a single session with a single stream to read, however many subagents end up working. The coordinator acts through delegation tools, which the platform gives it automatically.